**What does `comments_status: "not_enabled"` tell me?**

*New here. My Compliance API Security posture response opens with a few fields before the controls, and I can't tell what they're for. Is `not_enabled` an error?*

```json
{
  "type": "security_posture",
  "organization_id": "91012d09-e48b-438e-a489-1bebfd8fa6f9",
  "comments_status": "not_enabled"
}
```

It's an ordinary value in a normal response. A control can carry an attestation, and an attestation can have a comment saved with it. The `comments_status` string reports whether those comments were read for this response. Unless it is `available`, each attestation's `comment` field is `null`.

The other two fields identify what you received. `type` is fixed: this endpoint always sends `security_posture`. `organization_id` is the UUID of the organization that the results describe, which is useful when you store responses from several organizations together.